A university lecturer wants a tool that adds a quick multiple-choice question to his Zoom class, lets him reread it, fixes a typo in it, and removes it when he changes his mind. His teaching assistant, who is coding it, asks which permissions cover those four steps.

The granular scopes reference in the partner-built Zoom plugin for Claude (`granular-scopes.md`) lists a separate OAuth scope, meaning a permission string, for each endpoint that handles one meeting poll:

| Endpoint | Scope |
|---|---|
| Create a meeting poll | `meeting:write:poll` |
| Get a meeting poll | `meeting:read:poll` |
| Update a meeting poll | `meeting:update:poll` |
| Delete a meeting poll | `meeting:delete:poll` |

Each of the four comes in three forms: no suffix, `:admin` and `:master`. Updating, for example, is listed as `meeting:update:poll`, `meeting:update:poll:admin` and `meeting:update:poll:master`. A tool covering all four steps therefore draws on four different scopes.